**My role update for a service account came back 403. Where do I find the specific reason, and which errors should my code handle?**

Look in the response body at `error.details.error_code`. For the Update Service Account Workspace Member endpoint in the Claude API's beta organization API (`POST /v1/organizations/workspaces/{workspace_id}/service_accounts/{service_account_id}`), the endpoint-specific code is `sandbox_egress_restricted`, and it arrives with HTTP status 403.

That code is not the only possible failure. Like every Claude API method, this one can also return the general HTTP errors, so compare `error.details.error_code` against `sandbox_egress_restricted` before concluding that it is the cause. Also handle HTTP 400 for archived workspaces and rejections for archived service accounts.